**Is 20,000 tokens fine without a stream? What about 30,000?**

*Two endpoints in our Rust service call the Claude API. One sets `max_tokens` to 20000, the other to 30000. Both use `create()` with the default timeout. Does either need changing?*

The second one does. In the Claude API Rust SDK the dividing line is a `max_tokens` of 21,333. Your 20,000-token endpoint sits under it and can stay on `create()`, the non-streaming call. At 30,000 you are over it, and with the default timeout `create()` fails before the request is even sent. Move that endpoint to `create_stream()`, which delivers the response as a stream of events:

```rust
let params = params.max_tokens(30000);
let mut stream = client.messages().create_stream(params).accumulate().await?;
```